**Reusing an old response `id` on a message thread**

Picture an agent whose stored `previous_message_id` is one turn out of date. Its next continue request on the message thread (beta header `message-threads-2026-08-12`, Claude Messages API) fails, because no response `id` can be continued twice. With the newest `id` in hand, the agent simply continues from there. Without it, as when the response was never received, the agent has to send the entire conversation again in a new create request. The Claude API labels this 400 error `thread_already_continued`.